A veteran security analyst is asked to plan for an AI agent that stops doing what its operators intended, and she is unsure which of her team's existing skills apply. Jason Clinton, Anthropic's Deputy CISO, points to insider risk. In his CISO guide to agentic AI he argues that an agent that drifts out of alignment with its operator's intent is indistinguishable from an insider attack. He notes that the security industry spent 2019-2022 formalizing insider risk as a discipline distinct from perimeter defense. That work recognized that the most dangerous external attack vector is often one that compromises someone who already has legitimate access. Clinton names one operational difference for agents, which is response time: at agent execution speeds, responses measured in days are too long.